The Trello connector for Claude lists six write tools in the Claude marketplace, named for boards, cards, checklists, the Inbox, lists and the Planner:

```
trelloWriteBoard
trelloWriteCard
trelloWriteChecklist
trelloWriteInbox
trelloWriteList
trelloWritePlanner
```

Members and workspaces are treated differently. Each has a read tool, `trelloReadMember` and `trelloReadWorkspace` respectively, but the listing shows no write tool for either one.